A freelance web designer hit a usage cap in Claude Code and read a message about a "5-hour limit". She remembered a "session limit" from earlier weeks and wondered whether there were now two caps to track. Her team's onboarding notes still use the older phrase.

Both phrases refer to the same 5-hour usage window. Claude Code 2.1.312, dated October 27, 2026, changed usage limit messages to call that window the "5-hour limit" where they had said "session limit". The VS Code extension adopted the "5-hour limit" wording in the same release. It also began showing usage limit resets as a clock time, in the form "Resets at 3:10 PM". Working in VS Code, she can read the reset time directly from the message, and she updates the onboarding notes to the new wording.